The CSV fallback of the social-content-engine skill in Anthropic's Small Business plugin applies when HubSpot staging is not available. Claude exports a file that the user can import into Buffer, Later or their scheduler of choice. The column headers and the skill's example row are:

```
Date,Time,Channel,Caption,ImageURL,Status
2026-06-03,10:00 AM CDT,Instagram,"Summer Sale: 30% off candles ☀️ ...",https://canva.com/export/...,Scheduled
```